**sec-default on `tool.check`**

sec-default is the security default for organizations among Claude Code's built-in mods. On the `tool.check` event, which decides whether a tool call is permitted, any hook may answer any verdict. Where sec-default is seated, however, a plugin that a person installs never loosens a verdict, on any surface. The single exception is the plain prompt, meaning an ask that names nothing and that no host answers. A person's plugin remains free to tighten a verdict.